**Tool result clearing has a trigger, a minimum, exclusions and so on. Where are the equivalent settings for clearing thinking blocks?**

Thinking block clearing, the `clear_thinking_20251015` strategy of Claude API context editing (beta, header `context-management-2025-06-27`), has exactly one configuration option: `keep`. That option decides how many of the most recent assistant turns hold on to their `thinking` blocks.

Two forms are accepted:

- `{"type": "thinking_turns", "value": N}` preserves thinking for the last N assistant turns. N must be greater than 0.
- `"all"`, a plain string, preserves every thinking block.

If the edit has no `keep`, the default is `{"type": "thinking_turns", "value": 1}`. A Python edit that retains two turns looks like this:

```python
{"type": "clear_thinking_20251015", "keep": {"type": "thinking_turns", "value": 2}}
```